**Q: I audited our legacy prompts to speed things up, and one tool description came out longer than before. Did I do it wrong?**

Not necessarily. Auditing instructions, skills and tool descriptions that were written for older Claude models is a valid way to trim a Claude API prompt, but it doesn't only delete. When a tool was under-described, the audit can lengthen its description.

The mistake would be assuming the audit is automatically a latency win. Every uncached input token adds to time to first token, so added text can offset some of what was removed. Time the resulting diff as you would any other change, and check it on your eval. Since the edits touch `system` or `tools`, apply them between conversations rather than partway through one.